Silence and unrecognized sound produce different errors in Claude Code voice dictation. If audio arrived at the transcription service but yielded no words, move closer to the microphone, reduce background noise, and set the dictation language to the one you speak; this case reads `No speech detected`. If the recording held only silence, check that the system default input is the correct device and isn't muted or set near zero (macOS: System Settings → Sound → Input; Windows: Settings → System → Sound → Input). That case reads `No audio detected from microphone`.